A rotation student is handed a spreadsheet of gene symbols and told to find where each one sits in the genome. A second tab lists variants and compounds whose identifiers come from different databases and do not match.

Two skills in Claude Science, Anthropic's research app, fit these tasks when enabled. The `gene-database` skill uses NCBI Gene / Datasets to look up a gene by symbol or ID. It covers RefSeqs, GO terms, genomic location, associated phenotypes, and batch retrieval, which suits a whole list. For the second tab, `biothings-database` uses BioThings.io, comprising MyGene, MyVariant, MyChem, and MyDisease. It resolves identifiers across databases or pulls aggregated annotation for a gene, variant, compound, or disease in one call. The student asks in plain language, and Claude writes and runs the queries.